**No IT policy on the machine: what happens to an app's rules?**

Declan is a freelancer who wrote a small Agent SDK app that supplies managed settings to Claude Code. His laptop has no company policy at all. Having read that an app's rules can be ignored by default, he wonders whether he must switch something on.

He doesn't need to. The Claude Code setting he read about, `parentSettingsBehavior`, chooses between `"first-wins"` and `"merge"` only when an admin-deployed managed tier sits alongside the settings from the embedding host (the process that launches Claude Code). When no such admin tier exists, the key has no effect.

In Declan's case, his app's settings apply as the only managed tier. They are still filtered, as they would be under `"merge"`, where the filter keeps restrictive keys, so he shouldn't assume that everything the app supplies takes effect.